A newsroom's systems editor has limited Claude's Slack search across the editorial workspace to channels Claude belongs to. The research desk now needs wide search in its own channel, and he doesn't want to loosen the whole workspace.

Claude Tag's **Channels Claude can search** setting allows this, because the most specific scope with a value decides: first the channel, then the workspace, then the **Slack** page, which is **All public channels** until changed. Workspace and channel pages also offer **Inherit**, which takes the value from the level above. An override works in either direction.

An Owner of the Claude organization sets the research channel to **All public channels** on its **Advanced** tab under **Claude's access > Channels**. Search from there covers public channels across the workspace, even with the workspace on **Only channels Claude is in**. If the channel includes a guest, workspace search is unavailable.